# Troubleshooting: "isn't available in agent view" in Claude Code

Agent view is the Claude Code screen, opened with `claude agents`, that lists your background sessions (conversations that keep running without a terminal attached). It is in research preview. The hint `isn't available in agent view` means that a built-in command typed in the dispatch input at the bottom did not run. Your text stays in the input so you can edit it.

**If the command was `/resume`.** A bare `/resume`, or its alias `/continue`, opens a picker of past sessions for the repository you launched from, newest first. Sessions you deleted from the list appear there, and sessions that already have a row do not. `Enter` resumes the selection as a background session with its own row. The command fails in four situations:

- An id or search term follows `/resume`.
- The view is scoped with `--cwd`.
- The view was started with `--safe-mode`.
- The view was opened with a flag such as `--permission-mode` or `--settings`.

For the first, retype `/resume` with nothing after it. For the others, relaunch from your shell without the flag, then type `/resume` alone:

```bash
claude agents
```

**If it was another built-in.** Only a few commands run in agent view itself. `/exit` and `/quit` close it, `/logout` signs you out, `/login` opens the sign-in dialog, and `/model`, `/effort` and `/fast` set what the sessions you dispatch next start with. `/effort` and `/fast` need Claude Code v2.1.299 or later. Skills, your own commands and prompt-expanding built-ins such as `/init` go to a new background session as its first prompt. When a built-in shows the hint instead, attach to a session and enter the command there.